Two copies of the same integration live in a language-learning app's repository. One calls Anthropic's own API for experiments, and the other is a cut-down version for the AWS deployment, written on the assumption that anything reached through a cloud provider lags behind.

On Claude Platform on AWS, that assumption is wrong. Anthropic itself operates this service, which provides the Claude Developer Platform through AWS infrastructure, so its API surface matches the first-party Claude API with same-day parity. The team can keep one integration, construct the AWS client (in Python, `AnthropicAWS()`), and make the same calls with the same model IDs, such as `claude-sonnet-5-6`.

Parity has some per-feature exceptions, so the developers should check platform availability for each feature they depend on. Varying release schedules and a feature subset describe Amazon Bedrock, which is partner-operated.